**Q: I assumed the Process Street integration for Claude only answers questions and can't change anything. Have I got that right?**

No, it goes beyond answering questions. According to its Claude marketplace listing, the Process Street integration lets you ask questions about your Process Street data and also act on it. The listing's wording is: "Ask questions about your workflows, runs, tasks, users, and data sets, and take action on them safely." That sentence names five kinds of things you can work with: workflows, runs, tasks, users and data sets. The word "safely" is the listing's own description of how those actions are taken.